The public library's cataloguing assistant now has a dozen versions that differ only by throwaway experiments. Each time a librarian wanted to see a different model or one more tool in action, the developer updated the assistant, ran a test and changed it back.

On Claude Managed Agents, every update that changes an agent adds an immutable version, so experiments belong in the session instead. The `agent_with_overrides` form of the `agent` parameter replaces parts of the configuration for a single session, leaving the agent and its version history untouched. Five fields can be overridden: `model`, `system`, `tools`, `mcp_servers` and `skills`. With the Python SDK:

```python
session = client.beta.sessions.create(
    agent={
        "type": "agent_with_overrides",
        "id": agent.id,
        "model": "claude-opus-5-6",
    },
    environment_id=environment_id,
)
```

Overrides replace and never merge, so an extra tool requires a `tools` list naming every tool the session should have.